**Why would the Claude API reject my structured outputs schema when the Java SDK built the request without complaint? I only changed a `format`.**

The two checks cover different ground. Local validation, which `outputConfig(Class<T>)` runs in the Claude Java SDK without sending a request, confirms that you haven't used unsupported constraint keywords. It doesn't validate the values you give those constraints. Remote validation happens when the API receives the request and validates the JSON schema itself.

```java
@Schema(format = "date")
public String publicationDate;
```

In this Swagger annotation, `format` is the keyword and `"date"` is the value. If you replace `"date"` with an unsupported value, the class might pass local validation and then cause a remote error. A unit test that only builds the request parameters therefore can't confirm that your format values are accepted.